Five minutes is the time that Claude Academy lists for the fifth lesson of its 13-lesson course "AI Capabilities and Limitations". A learner arrives there straight from the lesson "Next Token Prediction" and moves on afterward to "Knowledge". That short lesson in position 5 is titled "Try It Out: Next Token Prediction".